A creative strategist at a small agency has a client meeting coming up. Before it, she needs to know why a campaign is performing the way it is, which ads are winning, and what rival brands are running. She also owes the design team a brief and the client a report.

Each of those jobs appears in the marketplace listing for GoMarble, a plugin described as GoMarble's paid media agent inside Claude. The listing says the plugin can diagnose performance, analyze winning creative, research competitor ads, write creative briefs and build reports. Mapped onto her list, the diagnosis covers the campaign question, the creative analysis covers the best ads, and competitor research covers the rivals' advertising. The brief for designers and the report for the client are the two documents that the listing says GoMarble can produce.